**Q: I'd like to make the PR Review Toolkit part of our routine. At what points in development does it suggest running a review, and with which arguments?**

The `/pr-review-toolkit:review-pr` command suggests three points. Before committing, run the general code and error handling reviews, fix any critical issues and then commit:

```
/pr-review-toolkit:review-pr code errors
```

Before creating a PR, stage all changes and run the full review:

```
/pr-review-toolkit:review-pr all
```

Address all critical and important issues, run specific reviews again to verify, and then create the PR. After PR feedback, make the requested changes, run targeted reviews based on that feedback, verify that the issues are resolved and push the updates.